Finding relevant literature with a natural language query, building a structured report that extracts and synthesizes data across several papers, and then fetching that report's detailed results are steps that can each be carried out programmatically. The plugin on the Claude marketplace whose listing describes these three capabilities is Elicit, which is meant for searching and analyzing scientific papers.